"This maps if [X]. Need [teardown / source code / deposition / expert] to confirm." That template records an open question in a patent claim chart, and writing it is the last of five actions applied to every element against every target. The four before it are locating evidence, quoting that evidence word for word, labeling the kind of mapping, and giving the cell a state. Together they make up the Map step, Step 3, in patent mode of the `/claim-chart` skill in Anthropic's litigation-legal plugin.